Injected instructions are one of the risks that the Claude Code HIPAA settings example README says its files don't cover. Content that Claude Code (local mode) reads from repositories, issues, and CI output can direct Claude to move content through the developer's own shell and Git. According to the README, only the sandbox network allowlist, the list of hosts that sandboxed commands can reach, limits where that content goes.